The Text-to-SQL with Claude guide in the Claude Cookbooks is made up of three parts inside `capabilities/text_to_sql`. The file `guide.ipynb` is the main tutorial notebook. The `data/` folder holds data files used for examples and testing. The `evaluation/` folder contains evaluation scripts that use Promptfoo, and the instructions for the evaluation are written in `evaluation/README.md`.